**The Configure option on the `/plugin` Installed tab in Claude Code**

**Configure**, available after you select a plugin on the **Installed** tab of Claude Code's `/plugin` panel, supplies the values that a marketplace plugin's bundled MCP server needs. Use it to resolve `Bundled MCP server "<name>" was not started: it needs configuration`. After you save, `/plugin` closes and Claude Code reloads plugins. The server starts once that reload applies.